**Q: I noticed a Discord plugin in Anthropic's `claude-plugins-official` repository. What does it actually do?**

It links a Discord bot to your Claude Code session. The plugin is one of Anthropic's channel plugins, kept in the repository's `/external_plugins` folder alongside the fakechat, iMessage and Telegram channel plugins. The connection goes through an MCP server that sits between Discord and Claude Code. Whenever the bot receives a message, that server forwards it to Claude. The server also supplies Claude with tools for acting on Discord: replying, adding reactions and editing messages.